**Q: Whenever I paste AI-written text into our templates, the fonts and numbering fall apart. I assume Claude for Word has the same problem?**

That assumption doesn't hold for this add-in. Claude for Word, available in Microsoft Word on Pro, Max, Team, and Enterprise plans, is built to keep formatting in two situations.

The first is editing a selection. Highlight a passage, tell Claude what to change (for example, "Tighten this paragraph and drop the passive voice"), and the edit leaves the surrounding styles, numbering, and formatting intact.

The second is filling a template. Claude drafts the content, and that content inherits the heading and paragraph styles already used in your document.